The founder of a coffee subscription business has a meeting tomorrow and needs to show how May's Facebook advertising compared with the period before, plus a breakdown ad by ad. Two QuickDesign CLI commands cover this, and they differ in freshness.

```bash
quickdesign meta insights --account act_X --preset last_30d --human
quickdesign meta insights --account act_X --since 2026-05-01 --until 2026-05-31
quickdesign meta report --account act_X --preset last_30d --human
```

`quickdesign meta insights` returns an account-level timeseries with a previous-period comparison. It calls the live Meta API, so it takes 10–30 seconds. It accepts either a preset such as `last_30d` or an explicit range with `--since` and `--until`, and he uses the range for May.

`quickdesign meta report` gives results per creative. That report is cached and may lag reality, which he keeps in mind when comparing it with the live figures.